Users of Tomás's tutoring app complain that the chat sometimes goes quiet in long sessions, and they assume it has crashed. The app runs on the TypeScript Agent SDK, and Tomás wants to show a label when the pause is a compaction.

`SDKStatusMessage` carries that signal. It is a status update with `type: "system"` and `subtype: "status"`, and its `status` field is either `"compacting"` or `null`. It can also include `permissionMode`, a `compact_result` of `"success"` or `"failed"`, and a `compact_error` string.

```typescript
import { query } from "@anthropic-ai/claude-agent-sdk";

for await (const message of query({ prompt: "Review lesson 12" })) {
  if (message.type === "system" && message.subtype === "status") {
    if (message.status === "compacting") console.log("Compacting...");
    if (message.compact_result === "failed") console.error(message.compact_error);
  }
}
```

Those three extra fields are optional, so his handler must work when a status message arrives without them.